**ap-processor and early-pay discounts**

The Payment Run reference of the ap-processor skill, in Anthropic's Small Business plugin, tells Claude how to present an early-pay discount to a business owner: "Show the dollar value, not the terms code." Its illustration uses the terms code 2/10 net 30, which means 2 percent off for paying within 10 days on a bill due in 30. On a USD 10,000 bill, those terms are worth USD 200 for paying 20 days early, and USD 200 is the figure the owner should see.